A veterinary clinic's software developer wants Claude to draft appointment follow-up notes for pet owners, and she is ready to spend the afternoon tweaking instructions. Anthropic's prompt engineering guidance for Claude expects her to have three things before the tweaking begins.

The first is a clear definition of the success criteria for her use case. For the clinic, she might decide that a good note names the pet, repeats the vet's care instructions, and stays under six sentences. The second is some way to test empirically against those criteria, such as running twenty past visits through the prompt and scoring each note. The third is a first draft prompt that she wants to improve.

The guidance is written on the assumption that all three exist: criteria that describe success, tests that measure it, and a draft that serves as the thing being revised.